# Decision guide: where should a Rust MCP server send its logs?

The right log destination for a Model Context Protocol (MCP) server in Rust depends on one question: is the server STDIO-based or HTTP-based? A STDIO-based server talks to its client over standard input and output, while an HTTP-based server answers with HTTP responses.

| Server type | Logging to stdout | Reason |
|---|---|---|
| STDIO-based | Never | Text on stdout corrupts the JSON-RPC messages and breaks the server |
| HTTP-based | Fine | Standard output doesn't interfere with HTTP responses |

**If the server is STDIO-based,** rule out `println!()` and `print!()` completely, since both macros write to standard output. The MCP weather server in Rust belongs to this group: it imports `transport::stdio` from `rmcp`, the MCP SDK crate for Rust.

**If the server is HTTP-based,** the ban does not apply. Log lines on standard output stay apart from the HTTP responses, so printing there does no harm.

**If you are choosing a logging library,** the recommended practice for Rust MCP servers has two parts:

1. Pick a library whose output goes to stderr (standard error) or to files, such as `tracing` or `log`.
2. Set up the framework so that nothing reaches stdout.

Consider a developer who reuses a helper function from an HTTP-based MCP server inside a new STDIO-based one. A `println!()` call in that helper was acceptable in the first server and would break the second, so it has to move to stderr or a file before the code is reused.